While drawing a data-flow diagram for a restaurant reservation assistant, a developer reaches the arrow between Claude and the remote booking server and wonders what label belongs there. The assistant sends `mcp_servers` in its Messages API requests, so it uses the MCP connector, the beta Claude Platform feature that calls remote Model Context Protocol servers without a separate client.

The connector falls outside ZDR (zero data retention) arrangements. Data exchanged with MCP servers is kept under Anthropic's standard data retention policy. That includes the tool definitions the booking server provides and the execution results its tools return, such as a list of open tables. She labels the arrow as standard retention and not ZDR eligible, and lists both definitions and results under it.